How much can a protocol reveal about group assignment? It may give something like the ratio of intervention to placebo participants, in prose or in a table, but it must leave out anything specific enough to undermine randomization, blinding or other bias-reducing procedures. This limit is set in the NIH-FDA Phase 2 and 3 IND/IDE protocol template that Anthropic's anthropics/healthcare repository carries for its clinical-trial-protocol skill, under Section 6.3, Measures to Minimize Bias: Randomization and Blinding.